**When the MCP client cannot show a form**

An MCP tool may still need the user's confirmation on a client that does not support elicitation, the feature for requesting input through a native form. The question can travel through the conversation instead: the tool's text result tells Claude to put it to the user and to retry the tool once there is an answer. Anthropic's `build-mcp-server` skill recommends this as the fallback, and its fastmcp example applies it on catching `CapabilityNotSupported`:

```python
except CapabilityNotSupported:
    return "Confirmation required. Ask the user to confirm deletion, then retry."
```